A ticket to the cloud team at an escape-room franchise reads only "set up Google access for the puzzle-hint agents," and the cloud team asks for specifics. The agents run on a self-hosted Claude Managed Agents server with `inference.provider` set to `vertex`, which sends calls to Claude Models on Google Cloud (Google managed).

The ticket should list three things. The project needs the `aiplatform.googleapis.com` API enabled, along with the Claude models that the agents use. The identity making the calls needs the `roles/aiplatform.user` role on that project. And that identity comes from Google Application Default Credentials: either the file that `GOOGLE_APPLICATION_CREDENTIALS` names, or the service account that Compute Engine, Cloud Run, or GKE attaches to the server.